**Five platforms yes, two platforms no**

Absent on Amazon Bedrock and on Microsoft Foundry (hosted on Azure), present on the other five: that pattern describes a group of four models for background compaction (async compaction, in beta on the Messages API). The five are Microsoft Foundry (hosted on Anthropic), Google Cloud (Google managed), Claude Platform on AWS, Amazon Bedrock (bedrock-runtime) and the Claude API. The models that fit the pattern are Claude Sonnet 4.6, Claude Opus 4.6, Claude Opus 5.6 and Claude Fable 5.2.